**A project ID that was never set explicitly**

Suppose a Python service runs `AnthropicGoogleCloud()` with no project variable in its environment and still ends up with a project. On Claude Models on Google Cloud (Anthropic managed), this happens because the beta clients fall back to whatever project Application Default Credentials reports. Not every credential type carries a project, so this fallback can't be counted on everywhere. To choose the project on purpose, set one of two variables: `GOOGLE_CLOUD_PROJECT` is read second, and the one read first is `ANTHROPIC_GOOGLE_CLOUD_PROJECT`.

```bash
export ANTHROPIC_GOOGLE_CLOUD_PROJECT=my-project
```